**Q: The setup checklist says "workspace ID" and I went digging through our Google Cloud project for it. Wrong place?**

Look in the Claude Console. For Claude Models on Google Cloud (Anthropic managed), workspace IDs appear there under Settings > Workspaces, and you can recognize one by its `wrkspc_` prefix. It's a separate value from the Google Cloud project ID. Put it in this variable:

```bash
export ANTHROPIC_GOOGLE_CLOUD_WORKSPACE_ID="wrkspc_..."
```

If you can't open the Claude Console, ask a person who has access to look it up for you. The SDK clients, which are in beta, raise an error without this ID unless a base URL is set through `ANTHROPIC_GOOGLE_CLOUD_BASE_URL`.